**Q: I assumed that calling `query()` twice in the same Python script would continue the conversation, like a chat. The second call seems to have forgotten everything. Is that a bug in the Claude Agent SDK?**

No, that's how it is designed. In the Python Claude Agent SDK, `query()` creates a stateless, single-turn agent interaction. Stateless means every call stands alone: it has no conversation memory and receives no context from queries you ran earlier, even in the same script. This suits one-off research tasks where you want a quick answer without maintaining state. If your second question has to build on the first, use `ClaudeSDKClient`, which keeps conversation history across multiple queries.